**Where can I check what role and seat tier I have in Claude for Government?**

Look at the **Account** tab in the Account portal, the part of the Claude for Government web portal that displays your own information. Open your agency's Claude for Government address followed by `/gateway` in a browser and sign in. The tab shows who you are and what access you have, including your name, email address, organization, role, and seat tier. Organization owners start in the organization admin area after signing in, so they first select **Switch to user view** in the page footer. If you have a question about the access listed there, ask your organization's owner.